**Cue — Beyond Slides: an overview**

Cue — Beyond Slides is a plugin listed in the Claude marketplace on claude.com. Its listing describes a tool that starts from notes and turns them into one of three kinds of presentation: animated presentations, pitch decks and workshop slides. The plugin is not limited to material shown on a screen, because it also supports print-ready documents.

According to the listing, work with the plugin moves through three stages. First, the user opens a private preview of the presentation. Second, the user revises that presentation in Claude. Third, the user presents it with cue. Revision and delivery therefore happen in different places: Claude is where the changes are made, and cue is what the user presents with.

Two components come with the plugin. One is named Cue, and it connects to cue.humanmeetsai.com. The other is named cue-decks. The names are easy to confuse, so it helps to keep them apart. "Cue — Beyond Slides" is the full name of the plugin as it appears in the marketplace. "Cue" on its own, in the list of what is included, is the component that makes the connection to cue.humanmeetsai.com, while "cue-decks" is the second included component.

The marketplace page for the plugin is at https://claude.com/marketplace/plugins/cue-beyond-slides, and it carries an "Add to Claude" link.